`addBeta("managed-agents-2026-04-01")` adds the Managed Agents beta identifier to a `FileListParams` request in the Anthropic Java SDK. Set it alongside `.scopeId(session.id())` and pass the params to `client.beta().files().list(...)` to find the files of one session. The returned page is iterated with `page.autoPager()`. Output files can take a few seconds to be listed after the session goes idle, so a very early listing may not show them yet.

```java
var page = client.beta().files().list(FileListParams.builder()
    .scopeId(session.id())
    .addBeta("managed-agents-2026-04-01")
    .build());
for (var entry : page.autoPager()) {
    System.out.println(entry.id() + " " + entry.filename());
}
```